Which thread holds the proof that a call was answered? It is the thread that made the call: a result there settles any call, and a confirmation there settles a built-in or MCP call. A client reconnecting to a Claude Managed Agents session with async tools (beta, header `managed-agents-2026-04-01`) applies that test to deduplicated candidates, since subagent calls show up on the primary thread too. The candidates are all custom tool calls and any call with `ask` in `evaluated_permission` (Java, PHP: `evaluatedPermission`; C#, Go: `EvaluatedPermission`).